Rafael writes test fixtures for a coding agent and needs believable history entries for two events: Claude writing a file, and Claude swapping one piece of text for another. He gave both events the same invented fields.

The Claude Messages API uses two different objects as the `content` of a `text_editor_code_execution_tool_result` block. A `text_editor_code_execution_create_result` carries one field besides `type`: the boolean `is_file_update`. A `text_editor_code_execution_str_replace_result` has an optional `lines` array of strings and four optional numbers, `new_lines`, `new_start`, `old_lines` and `old_start`, all of which may be null. Rafael's fixtures should cover a replacement result with those fields left out as well as one with them filled.

```json
{"type": "text_editor_code_execution_create_result", "is_file_update": false}
```

```json
{
  "type": "text_editor_code_execution_str_replace_result",
  "old_start": 12,
  "old_lines": 1,
  "new_start": 12,
  "new_lines": 2
}
```